`aud` takes a single audience in a Claude Platform OAuth (beta) client assertion, the JWT that an identity provider issues to authenticate an app. The right value is the app's own **Expected audience**, shown on its **Client authentication** tab. Neither the client ID nor the full URL of the endpoint being called belongs in this claim. For an app whose expected audience is `https://auth.claude.com`, the claim reads:

```json
{
  "aud": "https://auth.claude.com"
}
```